Research and a trading desk's quote history can both be fed with structured quotes and market color drawn from dealer chatter. The raw material consists of dealer runs, axes, chat and broker emails, and smaller Claude models do the parsing. Anthropic describes this use case in the trading and execution part of its guide "The AI Investment Firm".